# Questions and answers on the `/subpoena-triage` skill

*`/subpoena-triage` is a skill in the litigation-legal plugin of Anthropic's claude-for-legal repository. It triages a subpoena served on a company.*

**The company is a party to the case. Does the skill treat the subpoena as a new item?**
No. A party subpoena is discovery in a litigation already being tracked, so it should map to an existing matter. Claude is instructed to verify that the caption matches an entry in `_log.yaml`, the plugin's matter log. On a match, the subpoena moves to that matter's workflow and the triage is informational only.

**Is a demand from a regulator handled like a civil subpoena?**
The skill gives it a separate class, the regulatory civil investigative demand (CID), issued by bodies such as the FTC, SEC, DOJ or a state attorney general. Its rules and posture are different. In the skill's words, a CID is "often more deferential but also more consequential."

**How is an overbroad request identified?**
Claude asks whether each category maps to documents that the company plausibly has. It also asks whether a category is a fishing expedition, meaning overbroad and untethered to the claims or defenses of the underlying case.

**Do place-of-compliance limits stay the same for every subpoena?**
They do not. Trial, document and deposition subpoenas have different limits, so Claude applies the forum's rule, which it researches in the skill's Step 0.

**Which dates must be calendared, and when?**
Calendaring is an immediate action item covering four dates. The first is the response deadline, and a meet-and-confer with the other side to extend it is standard when more time is needed. The second is the objection deadline under the federal or state rule plus any local variant. The third is the production date, if no objections succeed. The fourth is the window for a motion to quash, where timing is critical if that path is pursued.